An optimized client can come in slightly below the published per-question costs for the Claude Cookbook zoom tool, since the wrap-up call of the zoom loop misses the cache. The two conditions measured on 2026-07-19 for claude-fable-5 and claude-sonnet-5 also differed in caching. Questions asked without the tool were one-shot requests, where caching does not apply, so they ran as single uncached calls. Questions asked with the crop-and-magnify tool ran with prompt caching.